**When server-side review leaves auto mode without an answer**

Claude Code's auto mode approves actions automatically on the basis of a classifier's decision. Sometimes the server-side classifier review yields nothing Claude Code can use for a given action, and auto mode then cannot determine whether that tool call is safe. Claude Code denies the action, and the wording to look for in that denial is `gave no verdict`. A parenthetical such as `(timed out)` follows those words only if Claude Code was able to work out the category of the failure.